**What exactly is in the `sub` claim of a Google identity token? I expected something like a project path.**

There is no path in it. In a Google-signed identity token used for Claude API Workload Identity Federation (WIF), which exchanges that token for a short-lived Claude API access token, `sub` holds the Google service account's numeric unique ID, for example `104892101234567890123`. The number is opaque and has no stable prefix, so its leading digits can't be used to group accounts. The readable address is a separate claim, `email`. To look up the numeric ID for your account, run:

```bash
gcloud iam service-accounts describe inference-worker@my-project.iam.gserviceaccount.com --format='value(uniqueId)'
```